**Tool set of a backgrounded `context: fork` skill**

A Claude Code skill with `context: fork` that runs in the background gets the narrower tool set that applies to background subagents. Subagents that fork the conversation are exempt from that narrowing, but the skill's subagent is a regular agent type, so the exemption doesn't cover it. If the skill's steps depend on a tool outside the narrower set, keep the full tool set with this frontmatter:

```yaml
context: fork
background: false
```